Printing the name and size of every file an agent produced, then pulling each body into a string, is a job for after the turn has completed. With Claude Managed Agents (beta) and TypeScript (`@anthropic-ai/sdk` 0.88.0 or later), it looks like this for a cloud sandbox:

```ts
for await (const f of client.beta.files.list({
  scope_id: session.id,
  betas: ["managed-agents-2026-04-01"],
})) {
  if (!f.downloadable) continue;
  console.log(f.filename, f.size_bytes);
  const resp = await client.beta.files.download(f.id);
  const text = await resp.text();
}
```

The name comes from `filename`, the size from `size_bytes`, and the content from `resp.text()` on the response of `client.beta.files.download`.